**Tool schemas in Claude tool use**

A tool, in Claude tool use, starts as a function in your own code. Writing that function is the first step. The next is a JSON schema that tells Claude which arguments the function expects and how to use it. The schema serves as documentation: Claude reads it to understand when a tool should be called and how to call it.

The format behind this documentation is older than tool calling. JSON Schema is a widely used data validation specification that has been around for years and is not specific to AI. The AI community adopted it because it offers a convenient way to describe function parameters and to validate data.

A complete tool specification has three main parts:

- `name` is the function name, such as "get_weather".
- `description` says what the tool does and when to use it.
- `input_schema` is the actual JSON schema, which describes the arguments.

A weather tool shows how the parts fit together. Its `name` is `get_weather`, and its `description` covers the tool's purpose and the situations that call for it. Its `input_schema` is an object with one string property, `location`, which is marked as required. Written as a Python dictionary and reduced to its types, that part looks like this:

```python
{
    "type": "object",
    "properties": {
        "location": {"type": "string"}
    },
    "required": ["location"]
}
```

The `name` and `description` sit beside this object in the specification, while the arguments are defined inside it.